**Thinking stripping on Claude Haiku 4.5, traced through one request**

Claude Haiku 4.5 keeps only the thinking of the turn in progress by default. Suppose a developer sends this conversation to the Claude API, with two thinking blocks (Claude's reasoning) and two prompt cache breakpoints.

```text
User:      What's the weather in Paris?
Assistant: [thinking 1] [tool_use]
User:      [tool_result, cache breakpoint]
Assistant: [thinking 2] [text]
User:      [text, cache breakpoint]
```

The last user message is text and not a tool result, so both thinking blocks are removed before processing.

```text
User:      What's the weather in Paris?
Assistant: [tool_use]
User:      [tool_result, cache breakpoint]
Assistant: [text]
User:      [text, cache breakpoint]
```